zoom-chatbot-claude-sample, Zoom's Team Chat chatbot that uses Anthropic's Claude for its responses, is configured with four environment variables. One of them is the Anthropic API key, and the remaining three carry the `ZOOM_` prefix. The samples reference in the Zoom plugin, kept in Anthropic's knowledge-work-plugins repository, lists them with placeholder values like this:

```bash
ANTHROPIC_API_KEY=your_api_key_here
ZOOM_CLIENT_ID=...
ZOOM_CLIENT_SECRET=...
ZOOM_BOT_JID=...
```